**Is there a Haiku, Fable or Mythos gap in Claude API OpenTelemetry export? I assumed that it covers Opus and Sonnet only.**

All five model families are represented. OpenTelemetry export from the Claude API supports these models:

- **Haiku:** `claude-haiku-5-5`, `claude-haiku-4-5-20251001`
- **Fable:** `claude-fable-5`, `claude-fable-5-1`, `claude-fable-5-2`
- **Mythos:** `claude-mythos-5`, `claude-mythos-5-1`, `claude-mythos-5-2`, `claude-mythos-preview`
- **Opus:** `claude-opus-5`, `claude-opus-5-5`, `claude-opus-5-6`, `claude-opus-4-5-20251101`, `claude-opus-4-6`, `claude-opus-4-7`, `claude-opus-4-8`
- **Sonnet:** `claude-sonnet-5`, `claude-sonnet-5-5`, `claude-sonnet-5-6`, `claude-sonnet-4-6`

Support spans version 5 models, several version 4 models, and the Mythos preview, so compare the exact model ID that your application uses against this list.